The README for an open-source terminal chat client has a feature table with a single column labeled "data handling". A contributor adding live "working on…" lines for Claude wants to put one checkmark in it and move on.

One checkmark would be wrong, because thinking titles (the beta Messages API feature that streams short status lines while Claude thinks) get two different answers on Claude Platform:

| Item | Thinking titles |
| --- | --- |
| Zero data retention (ZDR) | Eligible, with restrictions that apply to Covered Models |
| HIPAA | Not eligible |

Being ZDR eligible says nothing about HIPAA. A request from a HIPAA-enabled organization that sends the `thinking-display-titles-2026-12-01` header returns a 400 error. The contributor splits the column in two, records the Covered Models restriction beside ZDR, and makes the feature optional so that such users can omit the header and choose a display value other than `"titles"`.